Counting hosts doesn't tell you how many certificate authorities (CAs) a Claude Enterprise MCP tunnel should have. An engineer listing the CAs in use for a tunnel check may find that a second host is covered by the CA already listed for the first. That is the rule for an added host, which uses its first host's CA.